`sandbox.allowNestedUserNamespaces`, the Claude Code key (v2.1.305 or later) that lets sandboxed commands on Linux and WSL2 create user namespaces, treats `true` and `false` differently. A `true`, which loosens Bash sandboxing, counts only from `~/.claude/settings.json`, JSON passed with `--settings`, or managed settings that an organization deploys. Claude Code ignores it in a project's `.claude/settings.json` or `.claude/settings.local.json`, and ignores it from every source in a session with `CLAUDE_CODE_SUBPROCESS_ENV_SCRUB` set to `1`. A `false` counts from any file, by settings precedence.